A tech lead inherits an ageing warehouse inventory system. The same item goes by three names in the code, the structure needs work, and the cleanup is far too large for one sitting with an AI agent.

Each of those problems has a matching skill in Matt Pocock's Skills, a plugin listed in the Claude marketplace:

```
/domain-modeling
/improve-codebase-architecture
/wayfinder
```

`/domain-modeling` refines project terminology. The listing describes domain modeling as building a shared vocabulary, which speaks to the three competing names. `/improve-codebase-architecture` is for architecture optimization, and architectural decay is one of the four core failure modes that the plugin says it addresses. `/wayfinder` plans large multi-session work, which suits a cleanup that will span many sittings.

The tech lead would run `/setup-matt-pocock-skills` once in the repo first, to configure issue tracking and documentation paths.